A pub-quiz app streams questions onto a big screen as the model writes them, and a second job fetches answer sheets without streaming. Both were written on the belief that the first piece of every reply is the text. After the switch to Claude Opus 5.6, both break.

Claude Opus 5.6 has thinking on for every request, so a response can start with `thinking` blocks. Position-based parsing fails in both styles of code: `content[0].text` in the non-streaming job, and the stream handler that treats the first block as text. Each content block has a `type`, and checking it finds the text wherever it sits. The answer-sheet job in Python becomes:

```python
for block in response.content:
    if block.type == "text":
        print(block.text)
```

The stream handler needs the same rule. It should look at each block's `type` before sending anything to the screen.